**I ran a marketplace add in Claude Code and got "Fetching the marketplace from GitHub failed on both attempts." There are two errors printed under it. Which one am I supposed to fix?**

That depends on how your GitHub account is set up. A marketplace is a catalog that Claude Code installs plugins from, and when adding or updating one ends in `Fetching the marketplace from GitHub failed on both attempts`, the full output carries one error labeled `SSH` and another labeled `HTTPS`. If your GitHub account has an SSH key added to it, work on the `SSH` error. If it doesn't, fix the `HTTPS` error. When the clone failed on credentials, treat it as an `SSH authentication failed` or `HTTPS authentication failed` problem.